# Questions and Answers on the Zoom Plugin's Users Endpoint Inventory

The Zoom plugin in Anthropic's knowledge-work-plugins repository includes a reference file that lists the endpoints of the Zoom Users API. These questions come up when checking code against it.

**A path in the plugin's examples folder looks different. Which one should be trusted?**
The reference file should be. Its methods and paths are generated from the official Zoom API Hub `paths` object, and it exists for endpoint discovery and inventory. It describes `../examples/` as a place for orchestration patterns, not the canonical list of path names.

**How is a user's SSO token revoked?**
Send DELETE to `/users/{userId}/token` (operation ID `userSSOTokenDelete`). A GET on that path returns a user's token instead (`userToken`). The user's ZAK has a separate endpoint, GET `/users/me/zak` (`userZak`).

**Can a scheduler be added through this API?**
No POST operation is listed for schedulers. They can be listed or deleted at `/users/{userId}/schedulers`, and one can be deleted at `/users/{userId}/schedulers/{schedulerId}`. Assistants differ: `/users/{userId}/assistants` accepts GET, POST and DELETE, and a single assistant is removed at `/users/{userId}/assistants/{assistantId}`.

**Can collaboration devices or meeting templates be edited?**
Only GET operations appear for them. They cover the device list at `/users/{userId}/collaboration_devices`, one device's detail at `/users/{userId}/collaboration_devices/{collaborationDeviceId}`, meeting summary templates at `/users/{userId}/meeting_summary_templates`, and one meeting template's detail at `/users/{userId}/meeting_templates/{meetingTemplateId}`.